**How to start a billing connection with Claude Platform OAuth (beta)**

A billing connection begins with a pushed authorization request (PAR), a `POST` that registers the authorization parameters with `auth.claude.com`.

**1. Create the PKCE pair and `state`.** The `code_verifier` has 43 to 128 characters. The `code_challenge` is its SHA-256 hash, base64url-encoded without padding. `state` is random, used once, and at most 2,048 characters. In Python:

```python
import base64, hashlib, secrets

code_verifier = secrets.token_urlsafe(64)  # 86 characters
digest = hashlib.sha256(code_verifier.encode()).digest()
code_challenge = base64.urlsafe_b64encode(digest).rstrip(b"=").decode()
state = secrets.token_urlsafe(32)
```

**2. Send the request.** `CLIENT_ASSERTION` is a JWT from your identity provider, and `client_id` must accompany it.

```bash
curl https://auth.claude.com/v1/oauth/par \
  -H "Content-Type: application/x-www-form-urlencoded" \
  --data-urlencode "client_id=$CLIENT_ID" \
  --data-urlencode "client_assertion_type=urn:ietf:params:oauth:client-assertion-type:jwt-bearer" \
  --data-urlencode "client_assertion=$CLIENT_ASSERTION" \
  --data-urlencode "response_type=code" \
  --data-urlencode "redirect_uri=$REDIRECT_URI" \
  --data-urlencode "scope=billing:attribution offline_access" \
  --data-urlencode "state=$STATE" \
  --data-urlencode "code_challenge=$CODE_CHALLENGE" \
  --data-urlencode "code_challenge_method=S256" \
  --data-urlencode "connection_type=organization_shared" \
  --data-urlencode "connection_auth_target=platform" \
  --data-urlencode "user_profile_id=$USER_PROFILE_ID"
```

`scope` may also be `billing:attribution` alone. `redirect_uri` has to match one of the app's registered redirect URIs exactly and has the same 2,048-character limit as `state`. With `organization_shared`, an administrator approves on behalf of an entire organization. With `platform`, the connection's requests route to whoever owns the OAuth app. For `user_profile_id`, pick a profile in your own organization that stands for this customer and isn't archived.

**3. Redirect the browser.** Expect HTTP 201 with `request_uri` and `expires_in`. Send the person to `https://auth.claude.com/oauth/authorize` with `client_id` and `request_uri` and nothing more.

These parameters can change while Claude Platform OAuth is in beta.